**`networkPolicy.egress.anthropic`**

`networkPolicy.egress.anthropic` is the value in the Helm chart's `values.yaml` that holds the Anthropic rule of a Claude Enterprise MCP tunnel's egress policy. To point this rule at an HTTP forward proxy, give it two things: the forward proxy's IP ranges and the forward proxy's port. On a stack that is already running, make this edit only after the tunnel client's `doctor` check shows every pod using the forward proxy.